**Troubleshooting: Claude declined a request and no other model answered**

*Symptom.* An application on the Claude API uses fallback, which resends a refused request to another model, yet a user got no answer and no error was logged. A classifier refusal returns HTTP 200 with `stop_reason: "refusal"`, so the missing error is expected. Work through these causes.

**The decline was ordinary text.** Look at `stop_reason`. If the value isn't `refusal` and the reply simply says in prose that it won't help, fallback had nothing to react to. Answers that decline in ordinary text don't trigger it.

**The request carried a schema.** With structured outputs or strict tool use, a request can receive a refusal and no fallback attempt follows. Check whether the affected calls include a schema.

**The model is Claude Haiku 5.5.** Server-side fallback (beta), where the API retries inside one request, doesn't work for this model. The two working choices are client-side fallback (beta), a setting on the SDK client, and a retry you write yourself. A Claude Haiku 5.5 refusal also has no fallback credit, which is what your own retry would otherwise redeem to avoid paying for a second cache write.

**The call came from an uncovered path.** Fallback on the main request doesn't extend to other callers. Background workers, retry handlers, subagents and model calls made inside your tools each require their own.

**The API isn't the cause.** Classifier refusals are always on in both the Messages API and Managed Agents for supported models. On the Claude API, their status is available for the Messages API and beta for Managed Agents.